A regulatory affairs manager dislikes handing work to an assistant that goes silent. She wants to see which lookups are happening and whether they turned anything up.

The research step of the Clinical Trial Protocol skill, a Claude Code skill in Anthropic's anthropics/healthcare repository, tells Claude to always inform the user when performing regulatory research actions. Each action has a fixed status line:

- Database query: `🔍 Searching [DATABASE] for [terms]...`
- Document review: `📄 Reviewing [TYPE]: [name/number]...`
- Regulation lookup: `📋 Checking [CFR REF] for [purpose]...`
- Results found: `✓ Found [N] results: [summary]`
- No results: `⚠️ No direct matches. Expanding search to [alternative]...`

The skill's own example includes these lines:

```
🔍 Searching 510(k) Database for predicates...
✓ Found 12 cleared devices (filtering to top 5)
📄 Reviewing K201234 summary...
```